**Manage keys**, found under **Tunnels API** on the **Tunnels** page in claude.ai, is where an Owner revokes Tunnels API keys for Claude Enterprise MCP tunnels. For a research preview tunnel whose page says "Use connect tokens for this tunnel" or shows a **Beta token**, the Owner uses it on each active key if a Tunnels API key, cluster, host, or Owner's account could be exposed. The revocation comes before the follow-up steps for those exposures.